**Surely `{"type": "disabled"}` guarantees no `<thinking>` markup anywhere in the reply? QA just found some in a Claude Opus 5 answer.**

It gives no such guarantee on that model. When thinking is off, Claude Opus 5 can include `<thinking>` and other internal XML tags in the visible text of its response, so what QA found is a known behavior.

The recommended remedy runs opposite to intuition: let the model think. Use adaptive thinking by sending `"thinking": {"type": "adaptive"}`, and set `output_config.effort` to a lower effort level than you use today. For a product in which thinking must remain off on Claude Opus 5, check the prompt for instructions telling the model not to think and delete them, because they make the tags more likely.